Starting from blank configuration isn't always necessary when you replace a compromised Claude Enterprise MCP tunnel. Check what the old tunnel's banner said: if it read "This is a beta tunnel," write new files and don't reuse the old ones. In any other case you may hold on to your existing configuration, provided that it receives the replacement's ID and domain in the window between the Owner creating that tunnel and the install. The files in question are your Helm values or, on Docker Compose, `.env`.